The Enterprise Admin Console delivers settings to Claude Code, in the terminal and in VS Code, while a developer is signed in to the organization. Claude Code downloads the current console settings at every start. A session that stays open checks again every hour and applies most changes without a restart. Three kinds of change wait for the developer's next start of Claude Code: a change to the connection (the provider or gateway on the **Connection** page), to the **Model list**, or to the OpenTelemetry export.